**Q: What gets stored for Security posture attestations on a HIPAA-ready Enterprise plan?**

The fields are stored; comments usually cannot be saved in the first place. An attestation, made on the Security posture page in claude.ai, records how your organization stands on a security control. Its fields cover details such as the control, the value (Completed, Accepted risk, or Failed), the dates, and the account that attested. Its comment is the written answer saved with it.

The word "usually" leaves room for exceptions, and any comment that has been saved is stored. A HIPAA-ready Enterprise plan does not shorten how long Anthropic keeps the fields or a saved comment.